A team that only wants a hosted agent, with no infrastructure to operate, should choose Anthropic's managed option, according to the Claude Agent SDK hosting cookbook in anthropics/claude-cookbooks. Self-hosting on a cluster is aimed at a different group: teams whose agent has to run on Kubernetes that they control, whether because of a regulated environment, an existing platform, or custom networking. Those teams are the intended audience of the cookbook's Tier 3 guide, which covers Kubernetes with one pod per session.